**How a single call ends up at two prices**

Charges at two different models' rates can stem from one Claude API call. Picture `claude-opus-5` starting an answer, declining midway, and a second model finishing the job. Both attempts are billable: the partial one follows the prices of `claude-opus-5`, and the completed one follows the prices of the model that answered. Nothing is added on top for the retry mechanism itself. That mechanism is server-side fallback, a beta feature that retries refusals on another model and bills every attempt by the model that ran it.